An event planner's nephew set up her Claude assistant on Google Cloud's Vertex AI with a fixed script: ask Claude, run a function, ask again, run a function, show the reply. It works for questions that need exactly two lookups and breaks on the rest.

The fix is a conversation loop for multi-turn tool use, where tools are functions that Claude requests and the application's server runs. Instead of counting rounds in advance, the loop continues until Claude stops requesting tools. Each pass makes one decision based on Claude's response. If the response isn't asking for a tool, it is the final answer and the loop ends. If it is asking for a tool, the application runs that tool, adds the result to the conversation and calls Claude again. The number of rounds then follows what Claude requests for each question.